**Q: I've been told there's no way to get our EDR tooling inside the Claude Desktop sandbox VM. Is that still true for Claude for Government?**

There is a way, in beta. On Claude Desktop 6.6395.1 or later for macOS and Windows, your agency can run an approved vendor's endpoint detection and response (EDR) sensor inside the sandbox virtual machine, where Claude runs code and shell commands for Chat and Cowork. Weigh two consequences before enabling it. First, the sensor can send prompts, files, and Claude's responses to your EDR vendor. Second, the Allowed network hosts setting doesn't limit the sensor's traffic, so you can't rely on that setting to restrict what the sensor sends out.